The pia-generation skill of Anthropic's claude-for-legal privacy-legal plugin covers the case where a Privacy Impact Assessment (PIA) turns out to be unnecessary. When no statutory trigger applies and the team's house trigger isn't met either, Claude is given this response: "Doesn't look like this needs a PIA. Here's a one-paragraph note for the file explaining why, in case anyone asks." The outcome is a short written record rather than a full assessment.